**I assumed any MCP server bundled with Ory's Claude Code plugin would be hosted remotely by Ory. Is that how it works?**

No. The Ory Agent Plugin for Claude Code includes an MCP server named Ory Claude MCP, and the plugin's listing in the Claude marketplace marks it as "Runs on your computer." The server therefore runs on the user's own machine. Ory Claude MCP is one part of the Ory Agent Plugin, which also comes with skills such as ory-auth-setup and ory-local-dev, slash commands such as /local-up, and hooks that run around tool calls and sessions.